**Empty constructor in the PHP examples: how does it authenticate?**

*Every snippet shows a client built with zero arguments. No key, no token. I've already run `ant auth login` on my laptop. Does that count, or is an environment variable mandatory?*

It counts. The standard client in the Anthropic PHP SDK finds its credential without being handed one:

```php
use Anthropic\Client;

$client = new Client();
```

`Anthropic\Client` reads the `ANTHROPIC_API_KEY` environment variable, or it uses another configured credential. A profile created by `ant auth login` is one such credential, so your laptop is already set up for the Claude API. On a machine that has no login profile, such as a fresh server, set `ANTHROPIC_API_KEY` in the environment of the PHP process and keep the same two lines of code.